Priya runs the engineering team at a small logistics company. One of her developers, already a member of the team's workspace, has taken on new duties, and Priya wants to change what role he holds there from a script.

The Claude API has an endpoint for this job, called Update Workspace Member. It changes the workspace role of a user in a workspace. Priya calls it with the POST method at this path:

```
POST /v1/organizations/workspaces/{workspace_id}/members/{user_id}
```

She replaces `{workspace_id}` with the ID of the Workspace and `{user_id}` with the ID of the User, then sends the new role in the body as `workspace_role`. The full address starts with `https://api.anthropic.com`. A successful call returns a `WorkspaceMember` object, and in the example 200 response that object shows the role she set.